Viewing the call history of all users in Zoom, including account-wide data from Get account's call history and Get account's call logs, falls under an admin read scope. The same scope also lists Get call history, Get call history detail, Get call log details, Get call element and Get user's call logs. In the classic OAuth scopes reference kept by the Zoom plugin for Claude in anthropics/knowledge-work-plugins, it is named `phone_call_log:read:admin`.